**We've done tie-outs by hand for years, and the argument is always about where the numbers come from. Where does nav-tieout tell Claude to get them?**

From the fund's NAV (net asset value) pack. The nav-tieout skill, which belongs to the statement-auditor plugin in Anthropic's anthropics/financial-services repository, instructs Claude to pull each input for the recomputed limited partner (LP) capital account from that pack. It names four kinds of input:

- the LP commitment percentage
- fund-level P&L (profit and loss) components
- fee and expense totals
- waterfall outputs

This matches the roles the skill assigns to the two documents: the generated LP statement is under test, and the NAV pack is the source of truth.